**Q: When my Claude Managed Agents session goes quiet and the workflow run is finished, does the transcript just disappear on its own?**

No, it stays. In Claude Managed Agents, which uses the beta header `managed-agents-2026-04-01`, a session is a stateful resource, and its transcript persists until you delete it. The end of a workflow run, meaning one execution of a program the agent wrote to run many agents, doesn't change that. A session can start any number of runs over its life.

If you want a transcript gone, deleting it is up to you. On the data handling side, Managed Agents is also not eligible for zero data retention (ZDR), except for self-hosted Managed Agents under Legacy ZDR.